**Reading the response after updating a marketplace default**

A successful (200) call to `POST /v1/organizations/plugin_marketplaces/{marketplace_id}` in the Claude API sends back the marketplace itself. An example response carries `id`, `name`, `created_at` and `default_installation_preference`, the fields `last_sync_ended_at`, `last_sync_read_sha` and `sync_status` (`"success"`), a `source` of `"directory"`, an `owner` whose `type` is `"organization"`, and a top-level `type` of `"plugin_marketplace"`. This return value of Update Plugin Marketplace is a `PluginMarketplace` object. The call requires a Claude Enterprise organization and is unavailable with HIPAA readiness enabled or on Claude Platform (Claude Console).